**Questions and answers about the Data Analyst plugin**

**How is the plugin installed?**
The Data Analyst plugin, named `data`, comes from Anthropic's repository anthropics/knowledge-work-plugins. Run `claude plugin marketplace add anthropics/knowledge-work-plugins`, and then run `claude plugin install data@knowledge-work-plugins`.

**How does it reach a team's data directly?**
It uses MCP servers, the connections that enable direct data access, configured in `.mcp.json` or Claude Code settings. The plugin works best when connected this way. Its README suggests warehouses (Snowflake, Databricks, BigQuery, Definite or any SQL-compatible database), analytics/BI tools (Amplitude, Looker, Tableau), notebooks (Jupyter, Hex), spreadsheets (Google Sheets, Excel), orchestration tools (Airflow, dbt, Dagster, Prefect) and ingestion tools (Fivetran, Airbyte, Stitch).

**Which skills deal with SQL, exploration and charts?**
Three of its skills, or areas of analytical practice, do. `sql-queries` covers SQL best practices across dialects, common patterns and performance optimization. `data-exploration` covers data profiling, quality assessment and pattern discovery. `data-visualization` covers chart selection, Python visualization code patterns and design principles.

**What does the example for `/build-dashboard` show?**
In the README's illustrative workflow for this slash command, a user pastes CSV data. Claude generates a self-contained HTML file with interactive Chart.js visualizations and dropdown filters, and then opens the file in the browser for review.

**What does the example for `/validate` show?**
A user shares an analysis, and the illustration has Claude review its methodology, check a churn analysis for survivorship bias and verify the aggregation logic. Claude flags that the denominator excludes trial users, which could overstate the conversion rate, and closes with a confidence verdict on readiness to share.